CMEK key-use logs, the entries that a cloud key management service (KMS) writes when Anthropic uses a customer-managed encryption key, are not a per-read record. They live in CloudTrail, Cloud Audit Logs, or Azure Monitor. Since keys are cached for short periods during operation, one human read does not necessarily produce its own decryption entry. Their role is independent confirmation of key usage patterns, while the Access Transparency feed in the Compliance API serves as the record of each access by Anthropic personnel.